**Handling autocorrect capitals in remote approvals**

Phones often capitalize what people type, turning `yes abcde` into something like `Yes abcde`. A Claude Code channel that relays permission prompts deals with this in two places in its TypeScript inbound handler. It normalizes the captured request ID with `m[2].toLowerCase()` before returning the verdict to Claude Code, where `m` is the regex match. It also accepts either case when matching, which is the job of the trailing `/i` flag:

```ts
/^\s*(y|yes|n|no)\s+([a-km-z]{5})\s*$/i
```

Team and Enterprise organizations have to enable channels, which are a research preview.